Amazon Bedrock supports end-customer attribution for Claude through user profile IDs, the `uprof_` values that identify registered customers. Bedrock can't create the profiles, so they come from a Claude API organization or an organization on Claude Platform on AWS. Link your AWS account to that organization before sending an ID. On Bedrock the ID goes in a top-level `user_profile_id` body field, and only some models and endpoints take it; elsewhere it can return a 400. A successful Bedrock response doesn't confirm that the ID matches a profile.